Amara, a site reliability engineer, has three AWS values exported in her shell: an access key ID, a secret access key and a session token. She is writing a curl call to register a KMS key on Claude Platform on AWS. The `--user` option holds two of the values, and the third has no obvious place.

The session token travels in its own header. Anthropic's sample request for the beta Create External Key endpoint, which creates an organization-owned config pointing to a KMS key for workspace encryption, arranges the credentials like this:

```bash
--aws-sigv4 "aws:amz:$AWS_REGION:aws-external-anthropic" \
--user "$AWS_ACCESS_KEY_ID:$AWS_SECRET_ACCESS_KEY" \
-H "x-amz-security-token: $AWS_SESSION_TOKEN"
```

The key ID and secret are used for the AWS Signature Version 4 signature, and `x-amz-security-token` carries the token alongside them. Amara sends the POST to `https://aws-external-anthropic.$AWS_REGION.api.aws/v1/organizations/external_keys`.